`egress.gateway_key_file`, `egress.ca_cert_file`, and `egress.gateway_proxy_address` are the three required settings once `egress.gateway_enabled: true` turns on the egress gateway for a self-hosted Claude Managed Agents server. None has a default. `gateway_key_file` is the path of a file holding the key that the gateway presents to the server. `ca_cert_file` is the path of the PEM certificate of the gateway's certificate authority. `gateway_proxy_address` is the `host:port` that sandboxes use to reach the gateway's proxy port.